**Q: I'm new to modeling. If a typed-in number is correct, why does the 3-statement-model skill care so much that it be a formula?**

The skill, part of Anthropic's anthropics/financial-services repository, gives two reasons. First, the model must flex when scenarios toggle or assumptions change. A formula such as `=D14*(1+Assumptions!$B$5)` responds when the driver in the Assumptions tab is edited, whereas a hardcode, meaning a fixed number like `12500` placed in the cell, stays as it is.

Second, in the skill's words, "Hardcodes break every downstream integrity check silently." For these reasons it limits hardcoded numbers to historical actuals and to assumption drivers in the Assumptions tab.